**The /, @, and : menus in Claude Docs**

The insert menu (/), the mention list (@), and the emoji list (:) in Claude Docs share one set of keys. Once a menu is open, keep typing to filter it. The Down arrow and Up arrow keys move through the choices, Return (Enter on Windows) or Tab chooses one, and Escape dismisses the menu. The insert menu adds blocks such as tables and checklists, the mention list covers people, dates, doc tabs, and other docs, and the emoji list inserts an emoji by name.